**Q: I'm new to the Anthropic Terraform provider and just spotted a block called `multiagent_20261001` while listing my agents. What does it actually tell me?**

It reports three capabilities of an agent returned by the `anthropic_beta_agents` data source. The full path is `items.multiagent.multiagent_20261001`, and all three of its attributes are read-only. The first, `advisor`, tells you whether the session's primary thread can consult an advisor model. The second, `subagents`, covers whether the agent can spawn session threads. The third, `workflows`, says whether the agent can start workflow runs. The block lives under `items.multiagent`, the multiagent orchestration configuration, alongside another attribute named `coordinator`. Keep in mind that `multiagent` is null when the agent is single-threaded.